Putting a Claude Managed Agents agent on a schedule from SDK code comes last in setup, once IDs exist for both the agent and its environment. Installed tooling may predate the feature, so a check comes first: `ant beta:deployments --help` for the CLI, or `hasattr(client.beta, "deployments")` in Python. A failed check means sending `POST /v1/deployments` directly, with the beta header `managed-agents-2026-04-01`. A passed check means supplying `schedule`, `initial_events` and `async_tools` to `deployments.create()`.